**Which workspace owns a tunnel, and which organizations can use one**

Only organizations that Anthropic has enabled can make working use of tunnels into their private networks. Within such an organization, ownership follows the credential: the tunnel belongs to the workspace of the workload identity federation token. These rules describe Anthropic's MCP tunnels, the mechanism for reaching MCP servers in a private network, which the Anthropic Terraform provider exposes as the data source `anthropic_beta_tunnel`.